**Choosing a Foundry deployment for Claude Sonnet 5.6**

Claude Sonnet 5.6 can be deployed on Microsoft Foundry as Hosted on Anthropic or Hosted on Azure. A team that plans to use programmatic tool calling, code execution, the Files API or Agent Skills (Messages API) needs Hosted on Anthropic, since the Azure-hosted option responds to these with a 400. Switching to Vertex AI or Amazon Bedrock would not help, as neither supports them. The four features are GA (generally available) on Foundry, the Claude API and Claude Platform on AWS.